**Send file content** puts the whole file into Inference hooks file frames (Claude Enterprise, file checks in beta), where the upload route can send it. The whole file can include parts that the app doesn't show. Turn it on only if your AI security server needs the bytes and accepts request bodies up to 64 MiB, or lower **Largest file size (MB)** so frames fit. Turning **Check files** off also turns this switch off and lifts your size limit, and it stays off when **Check files** comes back on until you re-enable it.